Thirty-nine of 40 runs passed, a 97.5% success rate, for the top framework in Freedom Forever's in-house web automation tests, which simulated permit submissions on third-party websites. Competing agent frameworks landed at 20–60% and cost more, by the account of VP of Product Rob Richardson. He explained the lone miss this way: "The single failure was a rate limit issue from running dozens of parallel agents, not the agent itself." The framework that earned this result at the solar installer was Claude Agent SDK.